**Field reference: the Create session dialog box for a tunneled MCP server**

This reference covers the fields used to attach an MCP server behind an MCP tunnel to a Claude Managed Agents session. MCP tunnels on Claude Platform are in research preview. The tunnel stack, which runs in your network and includes a proxy, should already be running. The dialog box opens from **Create session** on the Sessions page, `platform.claude.com/sessions`.

**Workspace picker (sidebar).** Set it to the workspace holding the tunnel before opening the dialog box.

**Agent.** Pick **Create new agent**. An existing agent will not work here, since the dialog box adds MCP servers to new agents only.

**Name.** A name for the new agent.

**Select a server.** This menu sits on the card that appears after you click **MCP server** under **MCP servers**. Tunnels are at the top of the list. A tunnel is omitted if it lives in another workspace or lacks an active CA certificate.

**Subdomain.** The label that your proxy's `routes` map directs to the server, for example `wiki`. Proxy routes are subdomains of the tunnel's assigned **Domain**, which has the form `abcd1234.tunnel.anthropic.com`.

**Path.** The path that the MCP server itself expects, for example `mcp`.

**Resolves to.** A line to check rather than fill in. The example values above give `https://wiki.abcd1234.tunnel.anthropic.com/mcp`.

**Credential vaults.** Take out every vault that this session has no use for. When at least one stays, select the checkbox stating that you are authorized to use it.

**Create session (button).** It does two things: the Console saves the new agent, and it opens the session.